The CLAUDE.md file of the Sentry autofix quickstart (`managed-agents/sentry-autofix` in anthropics/claude-quickstarts) gives Claude a list of optional extensions. Claude is told to offer them only after the base loop works, the loop in which a Sentry issue becomes a Managed Agents session and then a pull request, and to ask which ones the user wants. There are seven: Outcomes, Seer webhooks, `SessionToolRunner`, an alert for a lapsed credential grant, a Slack notification, a feature-flag tool, and a schedule that replaces webhooks.